**Handling `pause_turn` in an async tool loop**

`pause_turn` on a Claude Messages API response with an unfinished server tool or MCP connector call means the response goes back with no `user` message after it. A late result, which is an async call's result sent in a later request, should wait until the next response that isn't paused. The API does accept one alongside the paused response, but Claude might take it for text in the other tool's output, tell the user, and wait.